**Does exit code 3 always mean a 401?**

*My MCP Inspector CLI job exits 3. I figured the token was just missing, but a colleague got the same number after declining a consent screen.*

Exit `3` covers every case where authentication failed or is required. The `code` in the JSON error line on stderr tells you which case it was:

| `code` | What happened |
| - | - |
| `auth_required` | A 401/403 or an SDK authorization error |
| `oauth_error` | The authorization server returned an OAuth error, such as a declined consent or `invalid_grant` |
| `oauth_timeout` | No OAuth callback arrived before the deadline |
| `step_up_declined` | A step-up was declined |
| `insufficient_scope` | A re-authorization still lacks the required scopes |

Your colleague's declined consent falls under `oauth_error`.